**Q: I tried out a custom bar at the bottom of Claude Code and decided I don't like it. What's the easiest way to turn it off?**

There are two ways to disable the Claude Code status line. The first is to run the `/statusline` command and ask it to remove or clear the status line. It takes natural language, so any of these works:

```text
/statusline delete
/statusline clear
/statusline remove it
```

The second is manual: open the settings.json where you configured it and delete the `statusLine` field. That field can be in your user settings at `~/.claude/settings.json` or in project settings, so check the place where you added it.